**Q: When my app throws at runtime, I figure the Dart and Flutter plugin for Claude just points at the bad line and leaves the fixing and checking to me. Have I got that right?**

That understates it. The dart-fix-runtime-errors skill in the Dart and Flutter plugin for Claude goes beyond locating the problem. It uses get_runtime_errors and lsp to fetch an active stack trace, locate the failing line and apply a fix. After that, it verifies the resolution via hot_reload. The full sequence has four steps: fetch the stack trace, find the failing line, apply the fix, and verify that the error is resolved. Applying the fix and checking it are both part of what dart-fix-runtime-errors does.